Deleting credentials is what remains possible through the Claude Tag API once a Bundle has an unsupported attachment. Other edits move to claude.ai, and the API turns away change requests for that Bundle even if they would leave it exactly as it is. Callers of this beta API, which is for Claude Enterprise organizations only, can recognize the situation by status `400` and the code `bundle_attachment_not_supported`.